**`workflow_run.status_ended` after an interrupt**

`workflow_run.status_ended` is the Claude Managed Agents (beta) event that reports the end of a workflow run, meaning one execution of a multi-agent program that the agent wrote. A prior `user.interrupt` does not suppress it: a run that ends after the interrupt still sends the event. One possible ending at that point is `timeout_error`. The lifetime of a run continues to elapse during a pause, so a run that paused after the interrupt can time out without ever resuming.